The header value `managed-agents-2026-04-01` belongs on requests that use async tools in Claude Managed Agents. Async tools let an agent go on working and reply to messages while its tool calls run. The feature's status is Beta on the Claude API, on Claude Platform on AWS, and on Claude Models on Google Cloud (Anthropic managed), so the beta header is required on all three. The feature itself is turned on for one session at a time, by giving `async_tools` this value when the session is created:

```json
{"type": "enabled"}
```